An engineering lead at a logistics company has a dozen internal tools, written by different people over time. She has heard that an older model was switched off, and she wants to know which strings to search for to find every tool that is affected.

The model is Claude Sonnet 4.5, whose retirement on the Claude API appears in the Claude changelog under Nov 30, 2026. A model ID is the string in a request that selects the model, and two IDs are affected:

```
claude-sonnet-4-5-20250929
claude-sonnet-4-5
```

Calls to either one return an error. The shorter ID without the date offers no way around the retirement, since it fails just as the dated one does. Any app that still uses either ID on the Claude API stops working until someone changes it, so her search has to cover both.